**A remote browser isn't covered by the shipped file policy**

When the browser that Claude operates runs remotely or at a hosting provider, without sharing a filesystem with your SDK process, path checks made in that process don't protect it. Such a setup calls for a separate approach to confining files. The limit applies to the file policy included with the browser toolset (beta, Anthropic Python and TypeScript SDKs), which looks at the SDK process's own filesystem: `BetaLocalFilePolicy` in Python, `BetaNodeFilePolicy` in TypeScript.